**Three properties of a sturdy event loop for Claude Managed Agents**

An application that approves tool calls in Claude Managed Agents (beta) reads events such as this `bash` call, held by an `always_ask` policy:

```json
{
  "type": "agent.tool_use",
  "id": "sevt_01def...",
  "name": "bash",
  "input": {
    "command": "pip install -r requirements.txt"
  },
  "evaluated_permission": "ask",
  "evaluation": {
    "type": "always_ask"
  },
  "processed_at": "2026-03-25T14:01:45Z"
}
```

The answer is a `user.tool_confirmation` event whose `tool_use_id` is this event's `id`. A loop that handles such events well has these properties.

**It reacts to the tool-use event.** A loop that waits for `session.status_idle` depends on the session running out of work. With async tools, the agent can keep doing other things while a call awaits confirmation, and the idle event might never come. The event above already holds the ID that the answer needs, so the loop starts the approval when that event arrives.

**It tracks calls independently.** In a session with async tools, a call you allow can begin while an earlier one still waits. Keep pending calls keyed by event ID, and do not assume that leaving the oldest one unanswered blocks a later call you have allowed. If the install must finish before a later command, hold back the later approval.

**It survives unfamiliar values.** The `evaluation` object names the policy in its `type`, and under the `auto` policy an `ask` or `deny` outcome adds a `reason_code` (`reasonCode` in Java and PHP, `ReasonCode` in C# and Go), such as `indeterminate` or `high_risk`. Give every branch on these two fields a default case that records the value and carries on, rather than raising an error. Whether a confirmation is due is read from the top-level `evaluated_permission`.